A crossword publisher's script reads top to bottom the way a person would think: hand the agent a theme, then start watching for its requests to the in-house word list. A reviewer flags those two lines as swapped.

The reviewer is right. For a Claude Managed Agents streaming loop that serves custom tools (functions the client runs), the event stream is opened first and the `user.message` is sent afterwards, while the stream is live. In TypeScript:

```typescript
const stream = await client.beta.sessions.events.stream(session.id);
await client.beta.sessions.events.send(session.id, {
  events: [{ type: "user.message", content: [{ type: "text", text: "Build a puzzle about rivers." }] }],
});

for await (const event of stream) {
  // handle agent.custom_tool_use and status events
}
```

Anthropic's reference custom tool loop is the exception. It reads the session history when it starts, and the `user.message` is sent before that loop begins.